Everything a restaurant group stores today sits in Google Cloud Storage, but its new menu-costing assistant calls Claude through Claude Platform on AWS. The developer would like to keep the assistant's safety records next to the group's other files.

Storage that you own is part of Enterprise Frontier Safeguards (EFS), in beta for eligible organizations. Anthropic writes Sealed Safety Data (prompts, responses and model reasoning, encrypted in Anthropic's format) to your bucket. Which provider can host it follows from where you use Claude:

- **Claude Platform:** Amazon S3 or Google Cloud Storage.
- **Claude Platform on AWS:** Amazon S3.
- **Claude Models on Google Cloud (Anthropic managed):** Google Cloud Storage.

Because the assistant uses Claude Platform on AWS, its bucket has to be in Amazon S3. Only Claude Platform offers a choice between the two providers.